**`plugin_<plugin>_<server>` values in `mcp_server.name`**

`plugin_<plugin>_<server>` is the form in which `mcp_server.name`, on Claude Code's OpenTelemetry metric `claude_code.cost.usage`, shows certain MCP (Model Context Protocol) servers verbatim from v2.1.312. It applies to a remote server with a fixed URL that a plugin from Anthropic's official marketplace declares. For such a server, `mcp_tool.name` can still read `"custom"`. The server name is replaced with `"custom"` when the plugin's marketplace copy didn't come from Anthropic's registered source, such as one mounted from a seed directory in a cloud session.